Reading 214 Gmail survey replies and 183 Slack brand mentions, sorting them into counted themes and writing a Microsoft Word readout is one job Anthropic shows Claude doing on "Opus High." A similar example turns 128 Slack messages and 46 support threads and survey replies from Gmail into a Word digest. A design example yields three social posts in 4:5 format on one proof sheet, built after Claude reads brand guidelines from Google Drive. These are the feedback and marketing sample tasks on the Claude product overview page.